**Upgrading versus downgrading between Claude model generations**

Reasoning always carries over when the thinking blocks were written by Claude Opus 4.8, Claude Sonnet 5, Claude Haiku 4.5, or an older Opus, Sonnet, or Haiku model, because all Claude models can read them. Moving the other way is restricted. A conversation switched from Claude Opus 5.5 to Sonnet 5 proceeds without the Opus 5.5 reasoning, since those earlier models accept blocks solely from each other. One more model is limited to that earlier set plus its own output: Claude Opus 5.